**We want to add an authenticated MCP server later in a session, so we'd attach its vault at that point too. Sound design?**

Half of it works. In Claude Managed Agents, `sessions.update()` can change `agent.mcp_servers` and `agent.tools` on an `idle` session. Vaults are different: `vault_ids`, the session's references to MCP credentials, is a create-only field. The SDK does expose an update parameter for it, which is misleading, because the API rejects the request with "Not yet supported".

Adjust the design so that vaults are attached when the session is created. Work out which credentials the session may need and pass their `vault_ids` in the create call, since a session that already exists can't take on a new vault.